Read-only is the condition attached to Production account access in the Claude marketplace listing for Checkout.com. Within that limit, a user can look up four kinds of information in their Production account: payment details, payment history, entities and processing channels. The same integration also lets users explore Checkout.com's documentation and API schemas. These lookups come from the Checkout.com MCP, the name the listing uses for the plugin's integration.